`CreateStreaming` in the Claude API C# SDK returns a stream that sends a new request on each pass over it. Iterating the stream and then also calling `.Aggregate()` on it therefore makes two requests. Pick one approach: `.Aggregate()` for the final `Message` alone, or `.CollectAsync(aggregator)` for events plus the final `Message`.

```csharp
// Final message only, in one pass
Message message = await client.Messages.CreateStreaming(parameters).Aggregate();
```